# Worked Example: Warehouse Charts in a Claude Tag Thread

Priya administers Claude Tag for her organization. The operations team keeps asking in its channel how weekly orders are trending, and the numbers live in Snowflake. The Snowflake connector fits the need: with it, Claude runs read-only queries on the warehouse in any channel where the connector is on and can answer with charts in the thread.

She already holds a programmatic access token that was generated for a dedicated Snowflake user. In **Organization settings > Claude Tag > Claude's connectors**, she clicks **Add** and selects **Snowflake**. The connect form asks for two values. Into **Claude's programmatic access token** she pastes the token from Snowflake. Into **Allowed websites** she types her account's host, which follows the pattern `yourorg-youraccount.snowflakecomputing.com`.

Priya pauses before saving. No one has added a Snowflake credential from this tab before, and the first credential for a service is on in every workspace and channel as soon as it is saved. Had she wanted only the operations channel covered, this would have been the moment to look up where a new connector applies. She wants all teams to have it, so she clicks **Connect**.

Two colleagues then try it. Marco opens a new thread and asks about weekly orders, and his thread picks up the connector on its own. Dana is continuing a thread from the previous day, so she has to name the service:

```text
@Claude use Snowflake to chart weekly orders
```